A sports blogger drafts tournament previews with Claude Opus 5. She asks it about a final played in late June 2026, and the reply does not match the match she watched. A friend had told her that the newest Claude models were trained on data through June 2026, so she expected better.

Her friend's date belongs to other models. Each Claude model has its own knowledge cutoff, the date where its training data stops, and Claude Opus 5 was trained on data up until May 2026. June 2026 is the cutoff for models such as Claude Opus 5.5. A late June final comes after the Claude Opus 5 cutoff, so Claude Opus 5 may not be aware of it and may not have accurate information when asked. She should confirm results from after May 2026 against the official scores before publishing.